**Beauty Salon CRM by MakeBox: an overview**

Beauty Salon CRM by MakeBox is a plugin in the Claude marketplace. It is aimed at hair, nail, lash and barber salons that run their CRM (the customer relationship management system that holds a business's client records) from the chat. With it, a salon can see the day by stylist, find free times, book and move visits, follow up missed visits, write to clients who are due, ask for honest reviews and plan posts.

The name needs one qualification, which the listing states directly: "The plugin is not a CRM by itself." It works with a CRM that is connected through MakeBox, and there are two options for that system. One is MakeBox CRM, and the other is the salon's own GoHighLevel. The plugin ships with a connector named Makebox Ghl, which connects to mcp.makebox.ai.

Salon tasks are only part of the scope. According to the listing, users get all MakeBox tools for GoHighLevel, which amounts to more than 700 actions for areas such as contacts, conversations, calendars, deals and workflows.

One included component, salon-front-desk, gathers much of the salon work under a single role. It is a front desk manager for a hair, nail, lash or barber salon, and its duties include bookings and free times, missed visits, clients who are due, reviews, offers and posts, and the first days with a new salon.